**A WebSocket prompt with no way to skip it for a host**

When Claude Code asks before Claude opens a WebSocket, you won't find a choice to skip later prompts for that host. The prompt appears when no allow rule covers the tool making the connection. In auto mode the classifier takes over the decision, except where an ask rule applies. The tool is Monitor, which runs background watches, and the relevant allow rule is written `Monitor`.